**Q: Several people in my Zoom meetings might share at once. Where does a Windows Meeting SDK app get the list of who is sharing?**

Call `GetViewableSharingUserList()` on the share controller, `IMeetingShareController`. The Windows Meeting SDK guide in the partner-built Zoom plugin for Claude (anthropics/knowledge-work-plugins) recommends it for getting all sharing users when there are multiple sharers. The guide contrasts the two capture types on this point: share capture takes its user list from the share controller, whereas video capture takes it from the participants controller. In the guide's example the call returns a list of user IDs, and the example uses the first one.

```cpp
IList<unsigned int>* sharingUsers = g_shareController->GetViewableSharingUserList();
unsigned int userId = sharingUsers->GetItem(0);
```